Designers at a landscape architecture firm complain that some entries in their research library show Claude's final plant list but not the discussion that led to it. The importer has a rule: when a chat and a cloud session from the same person look related, keep the longer one.

That rule loses data. When Claude in Chrome conversations are exported through the Compliance API (available for sessions to Claude Enterprise organizations), a side panel conversation can appear as a chat from the chat endpoints or as a remote session, meaning a Cowork session in the cloud with `product_surface` `cowork_remote`. A chat can continue in a remote session, and each can hold content that the other does not. Neither is a copy of the other.

The importer should store both records in full. Grouping related items for display is fine, provided neither the chat nor the remote session is discarded as a duplicate.